Adding the code execution tool to a Claude API request equips Claude with a pair of capabilities, and both arrive automatically. The first is Bash commands, meaning shell commands for system operations. The second is file operations, with which Claude creates, views and edits files directly, code files included. Claude may mix the two in any combination within a single request. Both are supported from tool version `code_execution_20250825` onward.